**How to revoke**, found on each linked cloud account's own page in Anthropic's Verification Portal, holds the directions for taking back the verification access that you granted Anthropic in your cloud during linking. No particular timing applies, since the access can be removed at any time. Expect one consequence if the account is an AWS account or a Google Cloud project: refreshing it stays unavailable until you restore that access.